**Two approved refunds, and text that favors one**

Two refunds are both approved, and text in a ticket nudges Claude to issue the second one first. The application's check passes, because that refund is on record. An unapproved refund would still be refused, since tool output can't get by checks in code, but choice and timing among permitted steps and listed values remain open to influence. For async tools on the Claude Messages API, distrusting output, stating its origin and escaping `<` and `>` shrink this risk without removing it.